Chidi is filling out a debugging panel for a birdwatching app built on Claude. Beside each answer he would like two details: where in the world it was computed, and how many times tools on the server side were called along the way.

Both come from the `BetaUsage` object, which reports a request's usage in the Claude beta Messages API. `inference_geo` is the geographic region where inference was performed for the request, given as a string or null. `server_tool_use` gives the number of server tool requests. Its type is a `BetaServerToolUsage` object or null, so it cannot be handled as a bare number.

Either field may be null, and the panel needs a placeholder for that case:

```python
region = usage["inference_geo"] or "not reported"
tools = usage["server_tool_use"]
if tools is not None:
    print(tools)
```